After adding code that trims old messages from long chats, the maker of a homework-helper app sees a new Claude API error: "tool_use ids were found without tool_result blocks immediately after".

A `tool_use` block is Claude's request to run a tool, and a `tool_result` block is the application's answer. An error like this one is the cue to check how those answers are formatted. The developer reviews the history being sent:

- Each `tool_use` block has a `tool_result` whose `tool_use_id` equals its `id`, even for tools that failed.
- The `user` message with the results comes straight after the `assistant` message with the calls, with no message between them.
- Within that `user` message, results come first and any text comes after them.

Here the trimming had removed a calculator result while keeping the assistant message that requested it, so the call was left unanswered.